Large static context is a strong fit for Claude's prompt caching, the feature that reuses a stored prompt prefix. Complete long-form material, images included, can go into the prompt without increasing response latency. Entire books, papers, documentation or podcast transcripts can be embedded so that users ask questions about them. Coding assistants can keep relevant sections or a summarized version of a code base in the prompt to improve auto-complete and code base Q&A.